Knowing that a Claude-powered app answered well leaves other questions open. How long was the reply, in words or tokens? How many tools did it call, and did the model refuse or run into `max_tokens`? If the output is structured, did it follow the format? What did the case cost, and how long did it take? The script that runs an eval's inputs through the app can log an answer to each of these per case, and such measurements are called side-channel metrics.